Hiroshi maintains the booking system for a chain of fitness studios. It must set up and edit Zoom classes for instructors across the account, but he does not want it able to delete meetings or change settings.

Zoom has two kinds of scopes, meaning OAuth permissions: classic and granular. The OAuth scopes-architecture guide in the partner-built Zoom plugin, found in Anthropic's knowledge-work-plugins repository, recommends granular scopes for specific operations:

```javascript
// ❌ Classic (broad)
scope: "meeting:write:admin" // Includes create, update, delete, settings, etc.

// ✅ Granular (specific)
scope: "meeting:write:meeting:admin" // Only create/update meetings
```

The classic `meeting:write:admin` is broad, bundling create, update, delete, settings and more. The granular `meeting:write:meeting:admin` allows only creating and updating meetings, so Hiroshi's system would receive the account-wide ability it uses and leave deletion and settings out.